**Q: The Claude apps gateway uses the Anthropic Messages format, so I assumed signing in to it would make Claude Code send every beta value, just like `ANTHROPIC_BASE_URL` does. Why am I seeing fewer?**

That is the expected behavior. The Claude apps gateway, Anthropic's self-hosted gateway, does speak the Anthropic Messages format, but it can route requests to any upstream provider. For that reason, when a developer signs in to one, Claude Code restricts itself to the `anthropic-beta` values and model-capability assumptions that Amazon Bedrock and Google Cloud's Agent Platform also accept. Setting `ANTHROPIC_BASE_URL` to a gateway is a separate connection method, in which Claude Code treats the gateway as the Claude API and sends the full set unless `CLAUDE_CODE_DISABLE_EXPERIMENTAL_BETAS` is set.